Professionals in investment banking, private equity, management consulting and investment firms include some of the heaviest users of Excel. An AI analyst aimed specifically at the top 1% of these Excel power users is Crunched. The product runs on Claude as its foundation, and Anthropic features it in a Claude Platform customer case study about Excel modeling for investors and advisors.